**If a customer has a default cap for all linked platforms and another cap just for my app, which one counts?**

The one for your app. In linked billing, the Claude Platform OAuth beta feature that lets customers pay for your app's Claude API requests, a cap set on your app's page under Linked platforms in the Claude Console replaces the customer's default cap for all linked platforms. A person with the Admin or Billing role at the customer can set or raise it.

There is a ceiling while your app isn't live: the cap can't go above $50 USD. Once a customer is refused with 402 `linked_organization_spend_limit_reached` at $50 USD, the refusal lasts until the next month begins, measured in UTC.